**What `additionalDirectories` loads and what it skips**

The `additionalDirectories` setting gives Claude Code read and edit access to directories outside the working directory, but it does not load their CLAUDE.md or `.claude/rules/` files. Skills are conditional. An added directory's skills load only when `additionalDirectories` is set in `.claude/settings.local.json`, and only in Claude Code v2.1.349 or later. An entry in the committed `.claude/settings.json` therefore grants file access without bringing in that directory's skills.